**A `send` closure built on `EventSendParams::builder()` (Managed Agents, Rust SDK)**

`EventSendParams::builder()` takes a session ID and a list of events, and wrapping it in a closure gives a Rust client of Claude Managed Agents (beta) a reusable way to send one event at a time. Both types come from `anthropic::types::beta::sessions::events`. Every call to the closure is awaited with `.await?`.

```rust
use anthropic::types::beta::sessions::events::{BetaManagedAgentsEventParams, EventSendParams};

let events = client.beta().sessions().events();
let send = |event: BetaManagedAgentsEventParams| {
    events.send(EventSendParams::builder().session_id(&session.id).events([event]).build())
};
send(BetaManagedAgentsEventParams::user_message("List the failing tests")).await?;
```